**Briefing: how StockPilot's forecasting skill handles uncertain numbers**

In the StockPilot workshop's inventory agent, the `forecasting` skill produces a demand estimate and the reorder-policy skill decides whether to order. Five rules in the forecasting skill govern doubtful figures.

**Malformed output is an error.** The `forecaster` subagent answers with JSON containing `{forecast_qty, confidence, method, flags}`. The main agent is told to parse it strictly and never to guess its way around a broken reply.

**Confidence and flags travel with the quantity.** The agent passes `{forecast_qty, confidence, flags}` to reorder-policy intact, because all three belong to the contract. At `confidence < 0.6`, reorder-policy escalates and does not auto-order. In the skill's worked example, a promo forecast with confidence 0.41 leads to no purchase order and an escalation through notify-templates for a human decision.

**An unvalidated fallback is capped.** Delegation relies on `callable_agents`, which the skill describes as a research-preview feature. If it isn't available, the agent computes the rolling mean inline and sets `confidence ≤ 0.55`. That value falls below the 0.6 threshold, so reorder-policy sends the case to human review rather than ordering on a number the agent couldn't validate.

**Uncertain promo lift is flagged.** The default is flag-for-review over auto-order. The skill reasons that ordering too much for a promo can be recovered from, whereas ordering too little means a stockout during peak attention. Where the promo's end date is known, the post-promo dip should also be accounted for, to avoid an overstocked channel afterward.

**The number must match the words.** The failure mode that the skill singles out is writing "could be ~3×" in prose while `forecast_qty` still holds the un-lifted baseline mean. In its words: "Anchor the *number*, not just the narrative."